**Q: New to this. What does `/init` change in my project when I use Abo Fles?**

It edits the project's CLAUDE.md file. According to the Claude marketplace listing for the Abo Fles plugin, the `/init` command adds an Abo Fles override block to that file. The block comes with tier suggestions, and those suggestions are based on what the project's code does. Tiers also matter elsewhere in the plugin: the auto setting of its `/agents` command, which shows or sets how many agents a task may start, is sized by tier. Abo Fles as a whole picks a Claude model and effort level for every subagent.